Yuki writes a physics homework helper. Some questions are trivial and others take many steps, so she is deciding whether to fix the amount of reasoning herself or leave that choice to Claude.

The `thinking` configuration in the Claude Messages API offers both. With adaptive thinking, Claude decides when and how much to think:

```json
{"type": "adaptive"}
```

With manual extended thinking, the developer sets a `budget_tokens` of at least 1,024:

```json
{"type": "enabled", "budget_tokens": 1024}
```

Two conditions shape her choice. Thinking tokens count toward the `max_tokens` limit, so she sizes `max_tokens` with the thinking in mind as well as the answer. Which `type` values are accepted depends on the model, so she confirms that her chosen model takes `"adaptive"` or `"enabled"` before she uses it.